# Glossary: five terms in Claude's browser use tool

The browser use tool is a client toolset: Claude asks for browser actions through the Messages API, and your application carries them out in a browser it runs. It is not currently available in Claude Managed Agents.

**Toolset entry.** The single item of type `browser_toolset_20260801` that you place in `tools`. It declares 31 member tools.

**Member tool.** One action in the toolset, such as `navigate` or `left_click`. A call's `input` is made up of exactly the parameters documented for that member. Where `tab_id` is optional and Claude leaves it out, the call targets the active tab.

**Optional member.** One of the four members that start out disabled: `javascript_exec`, `file_upload`, `read_console`, and `read_network`. They appear only after you enable them, which leaves 27 members by default. For security, keep `javascript_exec` and `file_upload` disabled unless you need them.

**Member result.** The `tool_result` your application sends back for a call. Its content is limited to `text`, `image`, and `browser_state` blocks. The four tab-management members (`new_tab`, `list_tabs`, `switch_tab`, `close_tab`) have a narrower rule: one `browser_state` block and nothing else.

**Untrusted input.** Anything a webpage supplies. Your tool results are the only route by which page content gets to the API, and all of that content falls in this category. So do the values you report in `browser_state`: tab titles, tab URLs, and each download's `url`, `path`, and `error`. Reads built from the accessibility tree or visible text leave hidden text out, so it doesn't reach Claude; reads built from raw DOM source would pass it along.